# Worked example: QC on a mouse sample that contains neurons

A researcher asks Claude to run quality control (QC) on single-cell RNA-seq data from a mouse sample containing neurons. Claude follows the single-cell-rna-qc skill from the bio-research plugin in Anthropic's knowledge-work-plugins repository.

**Gene annotations.** The skill advises checking them because mitochondrial gene prefixes vary by species: mouse uses mt- and human uses MT-. For this sample the prefix is mt-. The pipeline script `scripts/qc_analysis.py` accepts `--mt-pattern` for the mitochondrial gene name pattern, and `--help` shows the current default values.

**Tissue.** Neurons, like cardiomyocytes, naturally carry higher mitochondrial content according to the skill's best practices, which call for weighing such dataset-specific factors. The skill's own example applies different mitochondrial percentage cutoffs to different subsets, using functions from `scripts/qc_core.py`:

```python
adata = ad.read_h5ad('input.h5ad')
calculate_qc_metrics(adata, inplace=True)

# Apply type-specific QC (assumes cell_type metadata exists)
neurons = adata.obs['cell_type'] == 'neuron'
other_cells = ~neurons

# Neurons tolerate higher MT%, other cells use stricter threshold
neuron_qc = apply_hard_threshold(adata[neurons], 'pct_counts_mt', 15, operator='>')
other_qc = apply_hard_threshold(adata[other_cells], 'pct_counts_mt', 8, operator='>')
```

Here `ad` is the `anndata` package, and `apply_hard_threshold` returns a boolean mask. The code works only when `cell_type` metadata exists. The function `calculate_qc_metrics` also takes an `mt_pattern` argument for the gene name pattern.

**Another pass.** The first settings need not be final. The skill recommends iterating if needed, since QC parameters may require adjustment for the specific experiment or tissue type.

**Troubleshooting.** If a QC issue comes up, or the researcher wants a deeper understanding of the methodology, the skill directs Claude to load its reference file, `references/scverse_qc_guidelines.md`.